**How do I tell which linking route an AWS account needs before it sends Claude user profile IDs to Amazon Bedrock?**

Ask one question per account: do you want Enterprise Frontier Safeguards or zero data retention (ZDR) for it?

If you want either one, always start the link from AWS. Your Anthropic account team can tell you how, so ask them instead of using the Verification Portal for that account.

If you want neither, link the account from the Verification Portal. Afterward, tell your account team which accounts you linked.

On both routes, the account is linked to the organization that creates your user profiles, and every AWS account that sends user profile IDs needs its own link. You can't unlink an account yourself, so sort your accounts into the two groups before starting.